When Anthropic has verified a developer's identity, that developer's plugins appear in the Claude marketplace under the developer tier labeled "Verified". One plugin holding this tier is Cloudglue, which Aviary Inc. made for analyzing, searching and extracting structured data from video collections with Cloudglue's video understanding platform.